Priya, a first-year law student, is flipping through a study deck the night before her Torts review. Some cards carry bracketed notes and others have none, and she wonders whether she can memorize the clean ones without a second look.

Her deck came from the law-student plugin in Anthropic's claude-for-legal GitHub repository. The plugin's content-generating skills flag their confidence inline, with bracketed markers placed in the text. A rule statement or flashcard with no marker is one the skill is confident on. The plugin's README still tells students to "Trust the flags more than the absence of flags," because an unflagged rule does not replace checking sources before an exam. Priya should treat every marked card as a definite item to look up, and she should still compare the unmarked cards with her own sources before test day.